**Q: Am I right that in the k12-lesson-differentiation skill, a below-level model template is something students fill in, not a finished diagram to label?**

Yes. The science reference of Anthropic's `k12-lesson-differentiation` skill accepts partial model templates, meaning structured diagrams that students populate, and excludes completed diagrams they merely label. Other below-level scaffolds work similarly. A guided data table comes with column headers and units pre-filled, and students fill in observations, not the interpretation. A structured observation sheet carries explicit prompts such as "Draw what you see. Label any changes. Circle anything unexpected." Vocabulary support is a header-level word bank or brief glossary at the top of the task, and it includes everyday-language definitions.